**Q: We route Claude Code through our own gateway. I set custom model names and descriptions, but I've heard the `/model` picker ignores them with a custom base URL. Is that still the case?**

No. Claude Code 2.1.118 (April 23, 2026) made the `/model` picker honor the `ANTHROPIC_DEFAULT_*_MODEL_NAME` and `_DESCRIPTION` overrides when you use a custom gateway set through `ANTHROPIC_BASE_URL`. The `_MODEL_NAME` variant overrides the name, and the `_DESCRIPTION` variant overrides the description.

A later release added more for gateway users. Version 2.1.126 (May 1, 2026) made the picker list models from the gateway's `/v1/models` endpoint when `ANTHROPIC_BASE_URL` points at an Anthropic-compatible gateway.